**We want people to import Claude.ai chat history only from our own organizations. Does Claude Desktop have a setting for that?**

For third-party deployments, Claude Desktop v2.26454.0 (2026-10-06) added `claudeAiImport.allowedOrganizationUuids`, which lists the Claude.ai organizations that users may import chat history from.

Setting it had three effects. Users could import only by signing in to Claude.ai, they could import only from an organization on the list, and importing from a file was turned off. The last effect is the one to plan for: a user who expected to import from a file had to sign in to Claude.ai instead, and the history had to come from a listed organization.